An agent that looks up an order with a tool and reports the result to Claude is still inside the same turn. Its follow-up request to the Claude API must therefore carry every block of reasoning from that turn, both the `thinking` type and the encrypted `redacted_thinking` type. Picking blocks out one at a time risks missing some. The correct pattern copies the previous response's whole `content`, unmodified, into a single assistant message in `messages`.